Turning off **Anthropic Human Review** runs on its own clock. If a workspace's change to customer-owned storage under Enterprise Frontier Safeguards (beta) also disables review, that part can take up to 2 hours, and Anthropic's review team might still review the workspace's data until it completes. In the Claude Console, saving the workspace with your Amazon S3 bucket selected turns review off. In the Admin API, the request must set `inference_data_privacy.human_review` to type `disabled`.